Middleware in the Anthropic PHP SDK is your own code, run around every HTTP request that the client sends. It takes one of two forms: a callable that receives the request and `$next`, or an instance of a class implementing `Anthropic\Middleware`, whose `handle()` method has that same signature. The `middleware` request option accepts either form. A callable looks like this:

```php
use Psr\Http\Message\RequestInterface;
use Psr\Http\Message\ResponseInterface;

$forward = function (RequestInterface $request, \Closure $next): ResponseInterface {
    return $next($request);
};

$client = new Client(requestOptions: ['middleware' => [$forward]]);
```